A plant engineer at a packaging factory wants several AI agents watching her machines, but she has no wish to build the plumbing that runs them. She asks whether anyone has handed that layer off. ARIA (Adaptive Runtime Intelligence) did. Idriss Benguezzou and Adam Hnaien built it for Anthropic's Built with Opus 4.7 hackathon, where it won the Best Use of Claude Managed Agents prize, and Claude Managed Agents handled its agent infrastructure.

The builders put their effort elsewhere. Benguezzou worked on threshold evaluation, the KB schema and anomaly detection, and Hnaien took UX and visual language. In ARIA, five agents watch live signals, and when one detects or predicts a failure it produces a work order analyzing component, failure mode, urgency, parts and intervention window.